Zoho Analytics Cloud, a listing in the Claude marketplace, names four tools for the Zoho Analytics MCP connector, which lets AI assistants interact with business data and analytics using natural language. Under the heading "Tools", the listing gives them in this order:

- `ZohoMCP_executeTool`
- `ZohoMCP_getFeatures`
- `ZohoMCP_getSchema`
- `ZohoMCP_listTools`

All four names begin with the prefix `ZohoMCP_`.